# Design note: fitting Claude Security into a remediation workflow

**Context.** An engineering group on an Enterprise plan uses the Claude Security beta and wants new vulnerabilities to reach developers through tools they already use. This note maps each stage to a Claude Security feature.

**Detection.** Continuous Scanning runs an efficient scan when new commits land. Any new findings are surfaced for quick remediation.

**Notification.** Claude Security can send a webhook when a new finding is added, so the group uses that as its signal that something needs attention.

**Reading and resolving.** Two integration routes handle both tasks:

| Route | How this group uses it |
| --- | --- |
| Claude Security API | In its own tooling that reads and resolves findings |
| Claude Security connector (MCP), available in Claude and Claude Code | By engineers working with findings in those products |

**Fixing.** A developer moves from the finding into a Claude Code session and generates a targeted fix there. The patches that Claude Security suggests are meant for human review.

**Closing.** Claude Security checks findings that are still open against the code that changed. When the fix lands, it marks the finding fixed.

**Access.** Permissions are set at two levels. A single project is shared with a Full, Triage, or View role. Across projects, admins use RBAC (role-based access control) to decide who may create projects and who may view, triage, or manage all of them.